**Q: Most of our users already have Claude accounts. Can we lean on that somehow so they don't have to create yet another password with us?**

Yes, that is one of the two situations Claude Platform OAuth (currently in beta) is meant for. It lets a person use their Claude account to approve whatever your product is requesting. The fit is a product whose audience already uses Claude and where you want one of two outcomes: people register without setting a new password, or the usage gets paid for through their own organization. In both cases the person is signed in as a Claude user and grants your product's request. For your passwordless sign-up goal, the specific feature to look at is called Signing in with Claude.